**Claude Code at HubSpot, in stages**

HubSpot is a large North American software company whose agentic customer platform helps marketing, sales and customer service teams drive growth for hundreds of thousands of customers worldwide, from startups to enterprises. Its Claude Platform case study describes several stages in engineering's use of Claude Code.

**Evaluation.** HubSpot looked at multiple AI tools and named Claude as one of the preferred solutions in its AI tech stack. What settled the matter for engineers was first-class support in Claude Code for the Model Context Protocol (MCP), which let them link Claude straight to the company's existing services and internal systems.

**The 2025 rebranding.** During HubSpot's rebranding that year, teams used Claude Code to accelerate a frontend migration. The case study says the job would otherwise have taken months of manual work.

**Onboarding, then and at the time of the interview.** Francesco Signoretti, Engineering Lead on HubSpot's Developer Experience AI team, compared a newcomer's start with his own: "An intern recently joined my team and they've shipped updates to production much quicker compared to when I joined HubSpot four years ago." On his own work, he said, "Claude Code has helped me become a better engineer."

**What he expects next.** Signoretti's last point was a forecast. As AI continues to evolve, he expects his role to become more and more creative, with a lot of time unlocked for system design and for understanding the ideal user workflow that his team wants to develop.